Turning on a beta feature for batched Claude API requests changes the outer call in Ruby. The requests are still hashes with a `custom_id` and `params`. What differs is the path, which gains `beta` and becomes `client.beta.messages.batches`, and one more keyword next to `requests:`, named `betas:`. In the example, `beta_names` stands for the betas that the batch needs.

```ruby
client.beta.messages.batches.create(
  requests: [{
    custom_id: "request-1",
    params: {
      model: :"claude-opus-5-6",
      max_tokens: 16000,
      messages: [{ role: "user", content: "Explain ocean currents" }]
    }
  }],
  betas: beta_names
)
```